**My Claude API agent answers one question using tools and thinking. What do I have to change so it can take a follow-up?**

Nothing in the loop. Append the new user message to the same `messages` list and run the tool loop again. If your loop added each response back whole, the history already contains the thinking blocks (the blocks that carry Claude's reasoning) from the first turn, so there is no separate state to restore.

In Python, suppose `ask(question)` appends `{"role": "user", "content": question}` to a shared `messages` list and then loops over requests until Claude stops calling tools. A follow-up is a second call:

```python
ask("Will product MUG-7 sell out before a reorder lands?")
ask("How about MUG-9? Can both share one order?")
```

Both calls use one list, so the second question sees the earlier reasoning.